A consultant who likes building her own tools wants a view of her finances that her banking app does not offer ready-made. If she banks with Qonto, its Model Context Protocol (MCP) server lets customers connect their own Qonto data directly to Claude and build tools themselves, beyond the agents Qonto provides. Anthropic's case study on Qonto gives examples. Some customers made subscription-audit dashboards to cut what they don't use. Within weeks of launch, one user pulled his transactions, balances, labels and invoices into Claude, sorted flows across eleven business categories, and built live cash, burn and runway indicators. Sophie Cornay of Qonto's AI Lab described another user whose meeting transcript goes directly to Claude, which creates a quote on Qonto that is sent directly to the client.